**Scheduled tasks capability (formerly Routines)**

Scheduled tasks, previously called Routines, is a capability in custom roles on Claude Enterprise plans. It lets members create scheduled and webhook-triggered routines that run Claude Code autonomously in the cloud. Its reach extends beyond Claude Code: turning it off also turns off scheduled tasks for Cowork in the cloud and scheduled routines in the new unified Claude experience, which combines chat and Cowork.